The chief operating officer of a fast-growing company has asked three departments about hiring overseas and received three partial answers. He wonders why nobody can describe the whole project. The `international-expansion` skill in the employment-legal plugin of Anthropic's claude-for-legal repository gives this as its reason for existing: international hiring "gets handled sloppily at scaleups because nobody owns the full picture."

The skill names a blind spot for each function. Legal knows the employment-law questions but not the questions about permanent establishment (PE) risk, the chance that certain roles create a taxable presence in the country. Finance knows the cost model but not the employee-representation triggers. HR knows the compensation benchmarks but not the Day 1 compliance requirements. The skill responds by mapping the terrain and drafting the right questions for each stakeholder.